**Q: Claude Tag identity tokens: who decides permissions, what about claims I don't recognize, and can I block replays?**

Your authorization server decides. After verifying the identity token that Claude Tag presents in its JWT bearer grant, the server chooses what the agent (Claude's identity in one Slack channel) may do and issues an access token for it. One basis for that decision is the agent ID at the end of the `sub` claim.

Tokens may carry additional opaque claims. Ignore any you don't recognize.

As for replays, each grant carries a fresh identity token with a new `jti`, so your server may reject a `jti` it has already seen.